**Prefix checks: seven platform listings**

Prefix checks, which test the content preceding thinking blocks that a request returns to a Claude model with preserved thinking, are listed as stable on the Claude API and on six other platforms. Those six are Amazon Bedrock, Amazon Bedrock (bedrock-runtime), Claude Platform on AWS, Microsoft Foundry, Claude Models on Google Cloud (Anthropic managed), and Claude Models on Google Cloud (Google managed).